A platform administrator, Kwame, is planning how Anthropic's command-line tool should sign in. His automated jobs already have identities from an OpenID Connect (OIDC) provider, his engineers would rather log in interactively, and the jobs must act in one particular workspace.

Two releases of the `ant` CLI matter to his plan. Version 1.5.0, released on 2026-05-04, added Workload Identity Federation, interactive OAuth and auth profiles. One day later, version 1.6.0 (2026-05-05) allowed targeting a workspace for the OIDC federation token exchange. Workload Identity Federation suits the automated jobs, and interactive OAuth suits the engineers at their keyboards. Since his jobs need a chosen workspace, Kwame should set 1.6.0 as their minimum version: 1.5.0 introduced federation, but workspace targeting for the token exchange came only with 1.6.0.